A team building a freight-tracking assistant has a backend in several languages. The Java service already turns on a session option for tool calls, and a colleague porting the same setup to a Go worker finds that the Java spelling of the field doesn't exist there.

The option is async tools in Claude Managed Agents, which is in beta under the header `managed-agents-2026-04-01`. It is chosen when the session is created, through a field whose spelling depends on where the code is written:

| Where | Field name |
| --- | --- |
| API request | `async_tools` |
| Java SDK, PHP SDK | `asyncTools` |
| C# SDK, Go SDK | `AsyncTools` |

The Go worker therefore uses `AsyncTools` with a capital A, while the Java service keeps `asyncTools`. All three spellings refer to the same session-creation setting.